Picture the afternoon ahead for a developer at a tool-rental company: open the Claude Console from AWS, make a workspace for the equipment-advice bot, register the company's encryption key, and save new settings. She wants her permissions sorted before she starts.

Those tasks fall within the first two parts of setting up Enterprise Frontier Safeguards (beta) on Claude Platform on AWS, namely adding cloud resources and turning the feature on for a workspace. Alongside the storage and organization actions, her IAM principal needs eight more:

- Console: `AssumeConsole`
- Workspaces: `CreateWorkspace`, `ListWorkspaces`, `GetWorkspace`, `UpdateWorkspace`
- Keys: `RegisterKey`, `ListKeys`, `GetKey`

The "IAM actions for Claude Platform on AWS" page lists these. Her customer-managed key, an optional key created in AWS KMS, adds one more requirement: attaching it takes the KMS permissions for that key. Attaching is also permanent.